A language tutor plans to send a free phrase guide automatically to anyone who comments a certain word under her video. She is stuck on the wording: what the first private message should say, what goes on the buttons and what to reply in public.

The `dm-writing` skill in the Saypage plugin for Claude handles that copy. A Saypage comment-to-DM automation sends Instagram direct messages to people who comment a keyword. According to the plugin's marketplace listing, the skill writes the messages and button labels of such an automation: the opening message, the link message, the follow request, the email request and the public reply. The tutor can ask for all five, plus the labels. The skill also helps answer someone who wrote first, which applies when a prospective student messages her on their own.